The Alteryx plugin for Claude, found in the claude.com marketplace, includes three skills. They are named alteryx-asset-discovery, alteryx-designer and alteryx-insights. The first finds existing Alteryx assets and datasets, the second works on workflows, macros and analytic apps, and the third answers business data questions.